Nine models with no Claude Mythos among them, repeated across two APIs, describes how one cloud platform covers classifier refusals (requests that Claude's safety classifiers decline). The nine are Claude Haiku 5.5, Claude Sonnet 5.5 and 5.6, Claude Opus 5, 5.5 and 5.6, and Claude Fable 5, 5.1 and 5.2. Managed Agents carries them as a beta, whereas the Messages API carries them as Available. The platform is Claude Platform on AWS.